Google managed and Anthropic managed are the two Google Cloud examples of the Claude Messages API, and their requests are shaped differently. Google managed calls `aiplatform.googleapis.com` with `:rawPredict`, puts the model in the URL and sends `anthropic_version` in the body. Anthropic managed calls `claude.googleapis.com` on a path ending in `/invoke/v1/messages`, sends the `anthropic-version` header and names the `model` in the body.

```
# Google managed
https://aiplatform.googleapis.com/v1/projects/$ANTHROPIC_VERTEX_PROJECT_ID/locations/global/publishers/anthropic/models/claude-opus-5-5:rawPredict

# Anthropic managed
https://claude.googleapis.com/v1/projects/$ANTHROPIC_GOOGLE_CLOUD_PROJECT/locations/global/workspaces/$ANTHROPIC_GOOGLE_CLOUD_WORKSPACE_ID/invoke/v1/messages
```